**Q: We embed Claude Code through the Agent SDK and pass `disableAllHooks` in the `managedSettings` option. It works on some machines and does nothing on others. Why?**

Check two conditions. This use of the key requires Claude Code v2.1.309 or later. And on a machine where an administrator deploys managed settings, Claude Code ignores `disableAllHooks` from the SDK's `managedSettings` option unless the administrator lets an embedding host add policy.

Where the key does take effect, it stops user, project, local, and plugin hooks, plus any hooks in the SDK's `settings` option. It leaves three kinds running: the administrator's managed hooks, hooks from force-enabled plugins, and your own SDK hook callbacks.